The reason code `match_subject_prefix` appears in the Claude Console's authentication history when the `sub` (subject) claim in a GitHub Actions identity token has a format that the federation rule does not match. A federation rule is the Workload Identity Federation (WIF) setting that decides which workflow runs may get an Anthropic access token for the Claude API. On the GitHub Actions side, this mismatch causes more denied exchanges than anything else, since the last segment of `sub` differs among `ref:...`, `environment:...` and `pull_request` events.